**Q: Company lookups and exchange rates in Waybill.ge: supported? From where?**

Both are supported. The Waybill.ge plugin for Claude lets users check companies in the public registry, which its listing names as NAPR, and check official NBG exchange rates. As with the plugin's other features, the request is made in plain language, so a user could ask Claude to check a company in NAPR or to report an official NBG rate. These two checks sit alongside the plugin's connections to a company's own financial systems in Georgia, which include RS.GE e-waybills and e-invoices and read-only questions about accounting, deliveries, vehicles and bank accounts.